**Q: Could someone show me a plain curl command for creating a Skill directly on the Claude API? I learn best from a working shape.**

This command posts to the Create Skill endpoint of the Claude API:

```bash
curl https://api.anthropic.com/v1/skills \
    -H 'Content-Type: multipart/form-data' \
    -H 'anthropic-version: 2026-10-21' \
    -H "Authorization: Bearer $ANTHROPIC_API_KEY" \
    -F 'files[]=@/path/to/file'
```

It sends multipart form-data, sets `anthropic-version` to `2026-10-21`, passes your API key from `$ANTHROPIC_API_KEY` as a Bearer token, and attaches a file under `files[]`. Replace `/path/to/file` with your own path; the uploaded files must share one top-level directory with SKILL.md at its root. The example 200 response for this command is a Skill object whose `source.type` is `"custom"`, meaning authored by the platform user and private to their workspace.